**Q: What command shows me which address tripped `IP validation failed` on our Claude Enterprise MCP tunnel?**

Resolve the MCP server's hostname, replacing the example name with your own:

```bash
dig +short docs-mcp.example.corp
```

Where you run it matters. Use the host that runs the tunnel's proxy or, on a Helm install, a pod in the cluster. Then decide whether the address that comes back is legitimate. Keep IP validation on in either case, and allow another address range only if the address is legitimate. A research preview tunnel must be on release 3.0.0 or later for these instructions to apply.